A developer at a biotech lab hits a "too large to read" failure while exporting a huge session that ran on a researcher's machine. She shrinks the page size, which does not cure it. She then switches to reading from the beginning, but her HTTP client gives up after 30 seconds.

The Claude Compliance API endpoint `GET /v1/compliance/apps/sessions/local/{session_id}/messages` marks this 400 with the error code `transcript_page_read_limit_exceeded` in `error.details.error_code`. Lowering `limit` is not a reliable way around it. After a newest-first (`order=desc`) failure, the fix is an oldest-first walk, meaning one pass through the session's pages, started without `page` and without `order` or with `order=asc`.

For that walk, the client's request timeout should be at least 5 minutes, so her 30-second setting must rise to 300 seconds or more. She then follows `next_page` until it is `null`.